Before testing Claude API calls from a browser tab on your own machine, decide what the credential can reach and how long it lasts, because anyone who can open a webpage can copy a credential from its code. Choose a workspace with no production data in it, restrict the key to that single workspace, and pick a short expiration at creation time. The credential type for this local work with the Anthropic TypeScript SDK is a Developer API key.